**We built our refusal handling against the Claude API directly. Is there any cloud where the covered models match it exactly, so I don't have to redo my table?**

Three offerings match it: Claude Models on Google Cloud (Anthropic managed), Claude Models on Google Cloud (Google managed) and Microsoft Foundry (hosted on Anthropic). For Messages API classifier refusals, where a safety classifier declines and the response carries `stop_reason: "refusal"`, all three cover the same twelve models as the Claude API:

- Claude Fable 5.2, 5.1 and 5
- Claude Mythos 5.2, 5.1 and 5
- Claude Opus 5.6, 5.5 and 5
- Claude Sonnet 5.6 and 5.5
- Claude Haiku 5.5

Foundry hosted on Azure and the three AWS platforms have shorter lists, so they need their own rows.